A classroom aide is photocopying three versions of a history handout. She wonders whether teacher-only comments need to be removed first, and whether only the struggling group should get the word list.

Neither step is needed for the social studies worksheets of Anthropic's `k12-lesson-differentiation` skill. The three documents, `worksheet_group_a`, `worksheet_group_b` and `worksheet_group_c`, contain no teacher notes, look-fors or rationale.

All three include the same four supports: a vocabulary glossary, sentence stems, an "If you finish early" anchor task and an open-ended reflective prompt. The skill ties this requirement to rubric O5, which calls for UDL supports across all tiers rather than for the Below group alone. Each of the four elements is pulled from `shared`, the common content used by every document, so they are identical across tiers by construction. Group C students see the same glossary and stems as Group A students.